**`cacheScope: "public"`**

`cacheScope: "public"` is one of the two values of the field that controls who may cache a Model Context Protocol (MCP) result under SEP-2549 (created 2026-04-09, Final). It states that the response holds no user-specific data. Any client, shared gateway or caching proxy MAY store the response and serve it to any user. The value is appropriate for lists of tools, prompts and resource templates that are identical for all users. Changes to the protocol after finalization are reflected in the current MCP specification, not in the SEP.